A graduate student on a Pro plan asks Claude Duet to order a replacement laptop charger. He has never set up any way to pay, and Claude Duet responds by suggesting that he connect a wallet he hasn't used with it before.

The suggestion is normal. Claude Duet suggests connecting Link, Stripe's digital wallet, when someone asks for something that needs a payment. Connecting involves signing in to a Link account and approving access. He can also start the setup himself by selecting his avatar in Claude Duet, selecting the option to connect payments and choosing Link.

Connecting doesn't pay for the charger. Claude Duet can't pay with Link until he approves the amount in the Link app. Claude Duet is a research preview for Pro and Max plans in the US, Link is available only there, and it requires a US payment method.